An agent loop that trims its history by deleting a thinking block may lose more cached content than its author planned for. The reason lies in placement. On Claude Sonnet 5.6, say, reasoning can appear after the first tool result, after the second, and so on through the turn. With that many blocks set among the results, clearing or removing one invalidates more of the cache. This pattern of reasoning between tool calls is named interleaved thinking.